**Since a Claude pre-warm request generates nothing, do its thinking and effort settings matter at all?**

They do. A cache pre-warm request is a Claude API call with `max_tokens: 0` that fills the prompt cache ahead of real traffic. The thinking configuration and `output_config.effort` are rendered into the prompt, so a pre-warm with different values can write a cache entry that your real traffic never hits. Use the same thinking configuration and the same `output_config.effort` as your follow-up requests.

One limit applies here: a `max_tokens: 0` request is rejected with an `invalid_request_error` if extended thinking (`thinking.type: "enabled"`) is set, because it implies output that a zero-token budget cannot produce.